An in-house counsel faces a question too tangled for a single search: it needs several lines of research pulled together, and he wants to stay in control of anything consequential along the way. The Clio plugin for Claude lets him hand harder questions to Vincent, Clio's legal AI agent. Vincent plans its own research, reads the sources and returns an answer with citations. While Vincent works, Claude shows its progress, so he can follow what is happening. If Vincent reaches a step that needs his approval, Claude asks him before Vincent takes it. He gets a cited answer he can check against the authorities, and the approval steps stay his to grant. Using the plugin requires Clio Work.